# Code review: startup configuration for the Claude Code VS Code extension

A teammate on macOS proposed these VS Code settings for the Claude Code extension, whose build for that machine already bundles a Claude Code binary:

```json
{
  "claudeCode.usePythonEnvironment": true,
  "claudeCode.disableLoginPrompt": true,
  "claudeCode.claudeProcessWrapper": "/usr/local/bin/claude"
}
```

All three belong to the startup settings, which control how the extension starts Claude Code. The fourth startup setting, `claudeCode.environmentVariables`, is left unchanged here.

**`usePythonEnvironment`.** This line repeats the default, since the setting is already `true`. Confirm that the Python extension is installed, because activating the workspace's Python environment when Claude runs depends on it.

**`disableLoginPrompt`.** The default is `false`. Setting `true` skips authentication prompts and is intended for third-party provider setups, so keep it only if this machine uses one.

**`claudeProcessWrapper`.** Which version is `/usr/local/bin/claude`? Running your own binary in the chat panel in place of the bundled one calls for Claude Code v2.1.339 or later. An earlier binary reads the bundled binary's path, which arrives as its first argument, as a prompt, and `unknown option` errors can follow. If the older version has to stay, macOS and Linux allow a workaround: set the wrapper to an executable shell script that drops argument one and passes on the rest.

```sh
#!/bin/sh
shift
exec /usr/local/bin/claude "$@"
```

Please also note the side effects before merging. With `claudeProcessWrapper` set, conversations can start in a different permission mode, and terminal and tab access is unavailable.